The morning after launch, a support supervisor at a bike retailer on a Team plan tags Claude in a Slack channel and gets no answer. Slack is paired and Claude has joined the channel. The Owner remembers skipping a payment screen because the company card wasn't nearby.

That skipped screen explains the silence. Claude Tag, which is Claude working in a team's Slack channels on Team and Enterprise plans, runs on usage credits. Its channel messages and its tool actions both draw from the organization's usage balance.

Skipping the Buy usage credits step during setup is allowed, but Claude Tag stays silent in channels until the balance is funded. The fix is to fund the balance from the Usage page and then tag Claude in the channel again.